Send the full history every time a conversation moves off Claude Fable 5.2 to a different model and later returns. Thinking blocks that the current model can't read are dropped by the Claude API, they aren't billed, and the request completes successfully. For a record of what was dropped, add the `thinking-binding-controls-2026-08-01` beta header. The response then names every dropped block in its top-level `input_transformations` array, spelled `InputTransformations` in Go and C# and `inputTransformations` in PHP and Java.